**I remember Claude Code's auto mode just denying things on the spot when the server had no verdict, and then carrying on. Now it pauses and sometimes ends the turn. Am I misremembering?**

Your memory matches older releases. Before v2.1.280, when a response came without a server safety verdict, Claude Code denied each of that response's actions immediately, and it never stopped the turn for that reason.

From v2.1.280 on, auto mode handles missing verdicts differently. Claude Code waits before some `gave no verdict` denials, and after repeated responses with no verdict, auto mode can end the turn with a message starting `Auto mode is unavailable — the server returned no safety verdict for the last 10 responses`. Sending another message makes Claude try again.